**Q: My assumption is that a long-running agent on the Claude API should always have compaction, tool clearing and memory enabled, since more context management is better. Any reason not to?**

There is one: stacking them adds complexity at the same rate that it adds capability. Running all three covers more of the context problem, but it also gives you more knobs to tune and more interactions to trace when something goes wrong. They solve different problems. Compaction summarizes a conversation that has grown long, tool-result clearing drops old, re-fetchable tool outputs, and the memory tool stores notes that persist across tasks and sessions. Instead of asking whether to use all three, ask which of those problems your workload actually has, and add a feature when you can name the specific problem that it solves.